An Argo CD Application for a Claude Enterprise MCP tunnel takes the install's name, the one from the setup step that stores the connect token. Its destination is the Kubernetes namespace with that same name. Be careful about reusing an existing Application: if it belongs to a tunnel stack that is running, reusing it replaces that stack.